**When the Claude API rate-limits a turn in Slack**

A Claude Tag turn can stop midway because the Claude API has rate-limited the organization's traffic. Nothing that was done is lost, and Claude resumes from the stopping point either through its automatic retry or when a user pauses briefly and mentions it in that thread. After the retries are exhausted, Claude says it "stopped after retrying" and asks for a short wait followed by a mention. Both versions of the notice start with "I hit API rate limits".